**Organization-level reasons a design can't be sent to another app**

When users of Claude Desktop on third-party (3P) 20.10192.0 or later can't send designs to apps such as Gamma or Miro, the cause may lie with the organization and not with the user. One case is a HIPAA-ready organization on the Enterprise Admin Console, where sending a design out isn't possible. The other is an administrator's decision to turn off connectors for artifacts. An administrator who wants to block the **Send to** option makes that decision with the key `artifactsConnectorsEnabled`, set to `false`.